Code Mode in Claude Code is experimental and off by default. Anthropic's claude.com changelog of November 23, 2026 puts it this way: "Code Mode is experimental and stays off until you turn it on." The feature, in which Claude combines related tool calls into one piece of JavaScript, is therefore opt-in, and a user enables it by launching Claude Code with this command:

```
CLAUDE_CODE_EXPERIMENTAL_CODE_MODE=1 claude
```